An admin dashboard for a real-estate listing tool needs a history screen showing every revision of the assistant that drafts property descriptions. The developer was about to add a database table and write a row on every edit.

Claude Managed Agents (beta) already exposes that history. An agent, the persistent object holding model, system prompt and tools, gains a new version whenever an update changes it. The Go SDK lists all of them with `client.Beta.Agents.Versions.ListAutoPaging`, which returns an iterator:

```go
iter := client.Beta.Agents.Versions.ListAutoPaging(ctx, agent.ID, anthropic.BetaAgentVersionListParams{})
for iter.Next() {
    version := iter.Current()
    fmt.Printf("Version %d\n", version.Version)
}
if err := iter.Err(); err != nil {
    panic(err)
}
```

`iter.Next()` drives the loop and `iter.Current()` gives the item for that pass. The call itself returns only the iterator, so the error check is `iter.Err()`, placed after the loop. An empty `BetaAgentVersionListParams{}` is enough for the full listing.